Nevis, the wealth management platform that selected Claude Opus 4.5 and Claude Haiku 4.5, found that Claude could process an entire meeting transcript in a single request. The other models that Nevis evaluated required chunking, meaning the transcript had to be split into pieces, and Anthropic's case study describes that step as error-prone. Handling the whole transcript at once eliminated the chunking step for Nevis.